**I want human-readable names in our audit dashboard. For a published artifact whose ID doesn't start with `cart_`, where does the title come from now?**

Take `claude_artifact_version_id` from the `claude_artifact_published` activity in the Compliance API feed (`GET /v1/compliance/activities`) and look it up with Get artifact metadata. That is the route for artifacts other than Code Artifacts, which are the ones whose `claude_published_artifact_id` starts with `cart_` and which use List Code Artifacts instead. The activity's own `title` field is deprecated and no longer populated. Your dashboard needs a fallback for two situations: the version id is absent when the publish isn't linked to an artifact version, and the lookup doesn't work once the artifact has been deleted.